Priya manages a veterinary clinic and juggles several mailboxes: the clinic's Exchange address, a personal Gmail, an old Yahoo account that still gets vendor invoices, and a booking inbox on a plain IMAP server. She assumed an AI email helper would support only one provider.

The Spark plugin in the Claude marketplace can give Claude access to any Spark email account. Its listing names Gmail, Outlook, Exchange, iCloud, Yahoo and IMAP accounts among those covered, which includes every mailbox Priya uses. The condition is that each one is an account in Spark, on macOS or Windows. Once they are there, she sets how much Claude may do with each, because every account has its own access level in Spark Desktop > Settings > AI Agents.